**Already asking for advice most of the time?**

A browsing agent in Anthropic's tests consulted its advisor model at a rate of 86 percent with no prompting, using the beta advisor tool that pairs a working executor model with a higher-intelligence advisor. Adding a reminder before the second assistant turn lifted advisor use further while task performance stayed intact. So a high starting call rate does not by itself mean that this reminder, the mid-conversation nudge, will hurt results.